**Code review: a maintenance script using the Anthropic Ruby SDK**

The script under review prints every message batch ID from the Claude API and then uploads a large report file.

```ruby
anthropic = Anthropic::Client.new(timeout: 20)

page = anthropic.messages.batches.list(limit: 20)
page.data.each { |batch| puts(batch.id) }

file_metadata = anthropic.files.upload(file: File.read("/path/to/file"))
puts(file_metadata.id)
```

**Listing.** Claude API list methods are paginated, and `page.data` holds only the current page, so later batches are missed. Switch to the iterator that fetches more pages as required:

```ruby
page.auto_paging_each { |batch| puts(batch.id) }
```

If the script later needs to act between pages, loop manually: process `page.data&.each`, then `break unless page.next_page?`, then `page = page.next_page`.

**Upload.** Raw contents are valid input, as is a `StringIO`. Since this file is large, a `Pathname` suits it better, because it avoids paging the file into memory and sends the file name too:

```ruby
require "pathname"
file_metadata = anthropic.files.upload(file: Pathname("/path/to/file"))
```

Should the name or content type need to be set explicitly, build an `Anthropic::FilePart` and pass that as `file:`:

```ruby
file = Anthropic::FilePart.new(File.read("/path/to/file"), filename: "/path/to/file", content_type: "...")
```

**Timeout.** `timeout: 20` means 20 seconds for every request on this client, down from the 10-minute default for non-streaming requests. Please confirm that this is intended. A limit meant for a single call belongs in that call, as in `request_options: {timeout: 5}` on `anthropic.messages.create`.